**C# shop. What do I put in the URL to see the async tool loop tutorial's code in my language?**

Add `sdk_languages` as a query parameter to the URL of the tutorial "Build an async tool loop", which covers async tools on the Claude Messages API. For C#, the name is spelled out:

```
?sdk_languages=csharp
```

The names for languages other than Python are `typescript`, `csharp`, `go`, `java`, `php`, `ruby` and `rust`. Start from the program that the page shows. If you retrieve the page with a fetch tool that summarizes pages, ask it for the code word for word. If the fetch fails or has no program in your language, adapt Anthropic's sample Python async tool loop.